Orders at a small print shop arrive by email and must be keyed into an old desktop job-ticket program that has no integration options. A contractor built an agent on Claude Haiku 4.5 that reads the screen, clicks and types. The shop now wants it on Claude Haiku 5.5 through the Claude API, and the contractor hopes to change only the model name.

This kind of agent relies on computer use, the capability that lets a model operate a computer's interface. On the Claude API and on Google Cloud, computer use with Claude Haiku 5.5 needs the `computer_toolset_20260801` toolset. It is one of the breaking changes for code written for Claude Haiku 4.5, so a model swap alone is not sufficient. The contractor replaces the computer use tool in the request with `computer_toolset_20260801` in the same release that changes the model.